"Wait until tonight, there are estimates running." A moving company's team says this whenever someone wants to improve the Claude assistant that turns room inventories into truck plans. Prompt fixes sit in a queue until the office closes.

That freeze isn't needed with Managed Agents, a beta feature of Claude Platform. The agent, which is the saved configuration, is versioned: any update that changes it creates a new immutable version. A session, one run of the agent, pins a version at the moment it is created. Tweaking the prompt or adding a tool at midday leaves the estimates in progress on the version they started with.

The team sends the change with `POST /v1/agents/{id}`, or edits the agent's file and re-runs `ant apply` if the agent is managed that way. Sessions started afterwards get the latest version unless they pin one explicitly.